# Planning memo: models, cost and thread count for a catalog translation job

**Platform:** Claude Managed Agents (beta), multiagent session.

**Shape of the job.** A coordinating agent on the primary thread delegates each target language to a translator subagent. One translator definition is enough, because the primary thread's agent can call multiple copies of a single subagent. Each copy gets its own session thread, all associated with the same `agent`. A workflow run would also create session threads.

**Model choices.** Managed Agents supports these IDs:

- Version 5 line: `claude-fable-5`, `claude-fable-5-1`, `claude-fable-5-2`, `claude-mythos-5`, `claude-mythos-5-1`, `claude-mythos-5-2`, `claude-opus-5`, `claude-opus-5-5`, `claude-opus-5-6`, `claude-sonnet-5`, `claude-sonnet-5-5`, `claude-sonnet-5-6`, `claude-haiku-5-5`
- Version 4 line: `claude-opus-4-5-20251101`, `claude-opus-4-6`, `claude-opus-4-7`, `claude-opus-4-8`, `claude-sonnet-4-6`, `claude-haiku-4-5-20251001`
- Preview: `claude-mythos-preview`

**Cost.** The session budget is a single cap that all threads share, with the amount given in cents: "500" is $5. Each thread's cost follows the model served to it, so a thread served `claude-opus-5-6` and one served `claude-haiku-5-5` are priced at their respective models while drawing on the same cap. As the cap is reached, threads pause independently, so the translator copies should not be expected to stop together.

**Capacity.** The catalog has 30 languages, and a session allows 25 child threads at a time. The coordinator's primary thread is not counted, nor are advisor consultation threads or a workflow run's threads. A translator that has gone idle keeps its place until it is archived, so finished threads must be archived before the last five languages can each get a thread.